**Q: Numbers for contextual embeddings plus BM25 in the Claude Cookbook? I have 93.21% written down.**

That figure comes from the prose of the Claude Cookbook guide "Enhancing RAG with contextual retrieval" (September 13, 2024), which cites 93.21% Pass@10 for hybrid search. The printed evaluation output shows a different value. For Contextual BM25 hybrid search, meaning contextual embeddings combined with Elasticsearch BM25 keyword search, the run on 248 codebase queries printed these results:

- Pass@5: 88.86%
- Pass@10: 92.31%
- Pass@20: 95.23%

Pass@k measures whether the golden (correct) chunk was among the first k results retrieved. When you quote hybrid Pass@10, say which number you mean: 92.31% is the printed output, and 93.21% is the prose.